An analyst at an investment firm follows several drug companies. Before a meeting, her manager asks what kinds of lookups Claude could make if they connected it to a registry of clinical studies, and she needs an exact list.

The Clinical Trials Connector, which gives Claude access to ClinicalTrials.gov, provides six tools. A tool here is a named function that the connector makes available to Claude. Its listing on claude.com names them as follows:

```
get_trial_details
search_by_eligibility
analyze_endpoints
search_investigators
search_trials
search_by_sponsor
```

Four of the six are searches: `search_trials`, `search_by_eligibility`, `search_investigators` and `search_by_sponsor`. The other two are `get_trial_details` and `analyze_endpoints`. Since the analyst tracks companies, `search_by_sponsor` is the name she points out first, and she gives her manager the full set of six.